**I've been steering my agent by hand in `ant beta:sessions connect` and want my application to do the same things. What are those actions called in the API?**

Each intervention in the terminal view of the `ant` CLI corresponds to one event sent to the Managed Agents session (beta):

| What you do in the terminal | Event sent |
|---|---|
| Type text and press Enter | `user.message` |
| Press Esc while the agent is running | `user.interrupt` |
| Answer the "Allow tool call?" prompt | `user.tool_confirmation` |

The prompt in the last row appears when a tool call is waiting for approval. Ctrl+C is absent from the table because it only detaches your terminal and leaves the session running. In application code, session events go through the SDK's `events.send()` call.